**Decision guide: a funding query came back empty in the S&P Global funding-digest skill**

The funding-digest skill, part of the S&P Global plugin in the anthropics/financial-services repository, compiles funding rounds into a one-slide briefing. An empty result can have several causes, and the skill gives Claude a response for each.

**Is the name failing to resolve?** S&P Global's identifier system maps company names to legal entities, so a brand name may miss. Check `get_info_from_identifiers` first. If that fails, try the alias in `references/sector-seeds.md` or pass the `company_id` directly. Known mismatches include Together AI ("Together Computer, Inc."), Character.ai ("Character Technologies, Inc.") and Runway ML ("Runway AI, Inc.").

**Is the company a subsidiary?** DeepMind, GitHub, Instagram, WhatsApp, YouTube and BeReal are examples the skill lists as having zero independent funding rounds. Describe them as "acquired/subsidiary" and do not report them as "no activity."

**Has the company shut down?** Convoy, which closed in October 2023, still resolves in S&P Global's data but will never show new activity. The `references/sector-seeds.md` file flags such companies and should be consulted before one is included.

**Did the zeros come from the summary tool?** When `get_funding_summary_from_identifiers` errors or returns zeros, switch to `get_rounds_of_funding_from_identifiers`. The skill regards the summary tool as less reliable and says never to use it as the sole data source.

**Was the `role` parameter wrong?** A query from the investor's perspective needs `company_investing_in_round_of_funding`. Using `company_raising_funds` for it can return nothing, and the reverse mistake affects queries about companies that raise money.